**Q: How does Canopy describe a page of results without writing a separate wrapper for each entity type?**

The Canopy build plan, from Anthropic's archived riv2025-long-horizon-coding-agent-demo repository, makes `PaginatedResponseSchema` a generic function rather than a fixed schema. You pass it any Zod item schema, and it returns an object schema whose `items` field is an array of that item, alongside `total`, `page`, `limit` and a boolean `hasMore`. It is defined in `shared/src/schemas/common.ts`:

```typescript
export const PaginatedResponseSchema = <T extends z.ZodTypeAny>(itemSchema: T) =>
  z.object({
    items: z.array(itemSchema),
    total: z.number(),
    page: z.number(),
    limit: z.number(),
    hasMore: z.boolean(),
  });
```

Calling it with `IssueSchema`, for instance, yields a schema for a page of issues.